**Renaming a telemetry destination from Google Cloud**

To give an OpenTelemetry destination a new human-readable name through Google Cloud (Anthropic managed), send `display_name` (1 to 255 characters) in the JSON body. The request carries three headers: content type, API version and an Application Default Credentials bearer token.

```bash
curl https://claude.googleapis.com/v1/projects/$ANTHROPIC_GOOGLE_CLOUD_PROJECT/locations/global/claudeOrganization/invoke/v1/organizations/telemetry_destinations/$DESTINATION_ID \
    -H 'Content-Type: application/json' \
    -H 'anthropic-version: 2026-10-21' \
    -H "Authorization: Bearer $(gcloud auth application-default print-access-token)" \
    -d '{"display_name": "Staging collector"}'
```

Other edits reuse this URL and these headers, and a body with no fields isn't a valid update. The endpoint behind the call is Update a Telemetry Destination.